**Voice app, every real call streams. Must the cache-priming call set `stream: true` to match?**

No, and it can't. The Claude API returns `invalid_request_error` for any request that pairs `max_tokens: 0` with `stream: true`. A prompt cache pre-warm, meaning a zero-token request sent ahead of traffic to write the shared prefix into the cache, always goes out non-streaming, even when production streams. It returns immediately with `content: []` and `stop_reason: "max_tokens"`.

What should match your real calls is the cached prefix plus the thinking and effort settings. In the Python SDK:

```python
client.messages.create(
    model="claude-opus-5-6",
    max_tokens=0,
    thinking={"type": "adaptive"},      # same as real traffic
    output_config={"effort": "high"},   # same as real traffic
    system=[{
        "type": "text",
        "text": SYSTEM_PROMPT,
        "cache_control": {"type": "ephemeral"},
    }],
    messages=[{"role": "user", "content": "warmup"}],
)
```